**Where's the complete HIPAA guide from Anthropic? What I've read so far is about the Claude API, and I also need Claude Enterprise.**

Look in the Anthropic Trust Center at https://trust.anthropic.com/resources. The full HIPAA Implementation Guide is published there, and it covers Claude Enterprise as well as configuration requirements.

On the Claude API side, the essentials of HIPAA readiness are short: with a signed Business Associate Agreement (BAA) and a HIPAA-enabled organization, you can process protected health information (PHI) using supported API features, which the feature eligibility table lists. For Claude Enterprise, go to the Implementation Guide in the Trust Center.